The team behind a spell-checking library shuttles output by hand. Their agent proposes a change, an engineer runs the accuracy script on a build machine, lists pull requests with `gh`, and pastes both results into the chat.

Claude Managed Agents can automate that loop with custom tools run by the orchestrator, the team's process that reads the session's event stream. The pattern used for third-party APIs works in the same shape for the `gh` CLI, local eval scripts, or anything else that needs host-side authentication or binaries. A TypeScript declaration carries no credentials:

```ts
tools: [{ type: 'custom', name: 'run_eval', input_schema: { /* ... */ } }]
```

When an `agent.custom_tool_use` event arrives with `evaluated_permission` equal to `'allow'`, the orchestrator runs the script on the build machine and returns its output as `user.custom_tool_result`. The `ask` and `deny` cases are handled separately.